**ANTHROPIC_API_KEY and authentication priority in Claude Code**

`ANTHROPIC_API_KEY` is the environment variable that holds an API key for Claude Code. When it is set, Claude Code gives that key priority over an authenticated Claude subscription. Someone who has logged in with a subscription and also has the variable defined will therefore be authenticated through the API key. Anthropic designed this ordering deliberately, so that users have flexibility in choosing how they authenticate.